`/background` and the ← key gained a restriction in Claude Code 2.1.337. Both now refuse a session that uses `CLAUDE_CODE_OAUTH_TOKEN` from the user's shell when the saved login belongs to another organization. Both conditions have to hold for this refusal: the token comes from the shell, and the saved login is with a different organization.